Having context on a person's work from the very first message depends on reusing what that person has already set up. The memory, skills, plugins, and connected apps in an existing Claude account are all used by Claude Duet, the proactive work agent from Anthropic. The company gave this as the reason the agent starts with that context, in the announcement it published on December 10, 2026.